**How do I get the Claude Code extension in VS Code to go through our company's LLM gateway? I have a URL and a token but no idea where they go.**

They go in your VS Code user settings. An LLM gateway is a proxy your organization runs between Claude Code and the model provider, and the extension finds it through two variables. Run the **Preferences: Open User Settings (JSON)** command, then add them to `claudeCode.environmentVariables`, which takes an array of name/value objects:

```json
{
  "claudeCode.environmentVariables": [
    { "name": "ANTHROPIC_BASE_URL", "value": "https://llm-gateway.example.com" },
    { "name": "ANTHROPIC_AUTH_TOKEN", "value": "sk-gateway-key" }
  ]
}
```

Substitute your own gateway address and token for the example values. After saving, open the Command Palette and run **Developer: Reload Window**, which applies the saved setting.